# A Plugin Command Written in Markdown: The Demo Plugin's Greet Command

The Claude Agent SDK for Python, kept in the GitHub repository anthropics/claude-agent-sdk-python, includes an example demo plugin among its examples. A plugin, as the example itself describes it, is a way to extend Claude Code. The demo plugin supplies a custom command called the Greet Command, which is defined in a Markdown file at `examples/plugins/demo-plugin/commands/greet.md`.

The file reads as follows:

```markdown
# Greet Command

This is a custom greeting command from the demo plugin.

When the user runs this command, greet them warmly and explain that this message came from a custom plugin loaded via the Python SDK. Tell them that plugins can be used to extend Claude Code with custom commands, agents, skills, and hooks.
```

The definition has three parts. A heading gives the command its name, and a single sentence identifies it as a custom greeting command that belongs to the demo plugin. The final paragraph holds plain-language instructions to Claude, which apply when the user runs the command.

Those instructions ask Claude for three things. It should welcome the user warmly, it should explain that the message originated in a custom plugin loaded via the Python SDK, and it should tell the user what plugins are for. On that last point, the command file names four kinds of additions that plugins can bring to Claude Code: custom commands, agents, skills, and hooks. The Greet Command is itself an example of the first kind, a custom command delivered through a plugin.